**Run them or discard them: tool calls after a broken stream**

Whether to execute tool calls from an interrupted stream on a Claude API message thread (beta) depends on how the request was set up. With neither a strict tool nor a JSON output format, reply to the calls in the message you send next. With either one, leave the calls unexecuted and create a new thread whose conversation stops at your last message, without the partial response. The choice falls to your code because the SDK thread helper retains finished blocks from a dropped stream, and those can end in tool calls.